A two-person real estate startup wants several things visible in Claude: a short confirmation that a viewing is booked, a row of homes to compare, a map to keep open while chatting, and a large market dashboard. They tried squeezing everything into one layout, and none of it looked right.

An MCP App, an interactive interface within a Claude conversation, can appear in four placements called display modes: inline as a card, inline as a carousel, in a side panel beside the conversation, or full screen. Each suits different content and has its own constraints. The confirmation fits an inline card, the homes fit an inline carousel, the map fits the side panel, and the dashboard fits full screen. The side panel is for web and desktop and isn't available in every organization or conversation.